**Finding out why a Claude Code command is unavailable**

Seeing "Unknown command" used to be the result of running a Claude Code command that was switched off for one's provider, sign-in or an environment variable like `DISABLE_TELEMETRY`. Since Claude Code 2.1.326, such a command gives the reason instead. For features disabled by the provider or by an environment variable, the same release put the explanation in another place as well: a row in `/status`.